Personal assistance (3.8%), education (2.4%) and meeting intelligence (1.8%) all fell below the 4% mark, as did every other category outside the top eight in a 20-category taxonomy. These percentages are shares of the sessions that Anthropic sampled in May 2026 for its analysis of Claude Cowork, the chat-based counterpart to Claude Code's agentic capabilities.